**`disableAutoMode` and sessions that are already running**

The `disableAutoMode` setting, when set to `"disable"`, also affects Claude Code sessions that are in auto mode at that moment. Once the setting reaches a running session from an admin-deployed source, the session leaves auto mode and displays `auto mode disabled by settings`. Auto mode is the permission mode in which a classifier model reviews actions in place of the user. Versions before Claude Code v2.1.251 behaved differently: a running session held on to auto mode until the session ended.